# Waiting, Working, Retrying, Ended: A Textbook Account of Session State

In Claude Managed Agents (beta), a session is a stateful resource, and its status takes one of four values. Two of them describe activity. `running` says that the agent is executing at this moment. `rescheduling` says that a transient error has occurred and that a retry is happening automatically.

The third value, `idle`, describes waiting, and it covers several different situations. A new session begins there if it was created without `initial_events` (spelled `initialEvents` in Java and PHP, `InitialEvents` in C# and Go). A session in the middle of a task goes there when the agent needs a user message or a tool confirmation. A session that has finished its task also goes there. It is even possible for the status to read `idle` while a workflow run is still open. Since one label spans a session that has not started, one that is blocked on a person, one with an open run and one that is done, the label cannot establish completion without further evidence.

Readers used to batch systems often expect a successful job to end in a terminal state. Here, success leads back to `idle`. The fourth value, `terminated`, is reserved for a session that has ended for one of two reasons: an unrecoverable error, or being archived.

Status and storage are separate matters. Transcripts persist until you delete them, so a session that completed its work and went quiet still has its transcript. Managed Agents is not eligible for ZDR (zero data retention), apart from self-hosted Managed Agents under Legacy ZDR.